Before enriched leads can be enrolled in an Apollo.io outreach sequence, the `sequence-load` skill of the partner-built Apollo plugin creates a contact for each one and gathers the resulting contact IDs. Deduplication is switched on by setting `run_dedupe` to `true`. Every contact gets `first_name`, `last_name`, `email`, `title` and `organization_name`, and a `direct_phone` or `mobile_phone` is added when one is available. The tool behind this step is `mcp__claude_ai_Apollo_MCP__apollo_contacts_create`.